# Decision guide: keeping Claude Desktop users on Claude Console accounts

An organization may want people to use Claude Desktop with Claude Console sign-in and not with claude.ai accounts. Four approaches look plausible, and they give different results.

| Approach | Result |
| :- | :- |
| `forceLoginMethod` set to `"console"` in Claude Code's managed settings | People can still run local Code tab sessions with a claude.ai account. |
| `forceLoginOrgUUID` set to Console organization IDs only, in Claude Code's managed settings | Those local sessions don't start, but Chat stays usable with the claude.ai account. |
| `forceLoginOrgUUID` alone in the Claude Desktop policy, holding a Console organization's ID | Your people are locked out of Claude Desktop. Don't deploy this. |
| A third-party (3P) deployment of the whole app with Claude Console sign-in | Both local Code tab sessions and Chat on claude.ai accounts are stopped. |

Choose the last row when both paths must close. It requires Claude Desktop v4.16336.0 or later and is configured in the Claude Desktop policy, the app's device management configuration. Give `inferenceProvider` the value `anthropic` and `deploymentMode` the value `3p`. Versions before v4.16336.0 ignore `deploymentMode`, so keep `disableDeploymentModeChooser` at `true` for as long as any device runs one of them.

On Windows the policy goes in `HKLM`, and on macOS it is deployed as a machine profile. Nothing forces you to undo the first row: `forceLoginMethod` can remain `"console"` in Claude Code's managed settings. Before deploying, review the 3P column of the feature comparison and how your Claude Code settings apply on 3P.